An analyst at a security-testing platform exports all customers every night and marks which ones Anthropic has admitted to its program for cyber work. One customer shows as blank in the export, although an engineer who looked up that single record saw it approved.

Both readings are possible in the Claude API. A user profile is the record of an end customer, and its `programs.cyber` field gives that profile's standing in the Cyber Verification Program. It is `null` when the profile has no status in the program. Only retrieving the profile gives the full answer, however. A list or update response can show `null`, or a status other than `active`, for a profile that reads `active` when retrieved.

The nightly job should retrieve each profile whose standing matters. The `programs` field is absent under `user-profiles-2026-09-04` and earlier beta headers.